Advice from the advisor model can be cut short when the Claude API's beta advisor tool has a per-call output cap, set by `max_tokens` on the tool definition. Two things mark that outcome. The executor model, which does most of the generating and receives the advice, sees a truncation note added to the end of it. The result block for that advisor call also carries a marker, `stop_reason: "max_tokens"`.